**Three-dot menu > Archive on the Tunnels page**

**Archive**, in a tunnel's three-dot menu at **Organization settings > Tunnels** (https://claude.ai/admin-settings/tunnels), closes the connections of a Claude Enterprise MCP tunnel. In a compromise, an Owner selects it unless the tunnel is already archived, then tells the engineer who runs the stack. Archiving is permanent. When only an Owner's account could be compromised, check each tunnel beforehand and archive only one with an unknown certificate or token; if none has one, stop and tell the engineer.